`ANTHROPIC_FEDERATION_RULE_ID` is the environment variable where a SPIFFE workload carries the ID of its Anthropic federation rule. A federation rule, part of Workload Identity Federation for the Claude API, matches the workload's SPIFFE ID and audience and targets a service account. Its ID has the form `fdrl_...`, and it is set on the workload once the rule has been created.